**`assume_role` on a `mantle` upstream**

`assume_role` is an optional block on a Claude apps gateway `mantle` upstream that names the role this upstream's requests go through. Its keys match those on a `bedrock` upstream, including `session_name` for per-developer AWS cost attribution. It requires a gateway on Claude Code v2.1.318 or later, and older gateways exit at startup with `Unrecognized key(s) in object: 'assume_role'`.

```yaml
upstreams:
  - provider: mantle
    region: us-east-1
    models: [claude-opus-4-7, claude-haiku-4-5]
    auth: {}
    assume_role:
      role_arn: arn:aws:iam::123456789012:role/claude-gateway-bedrock-user
      session_name: email
```